**`max_tokens` as a ceiling shared with the summary**

`max_tokens` is one value with two effects on any Claude Messages API request that includes the `compact_20260112` edit. That edit enables threshold compaction (beta), in which the API summarizes older context once input tokens reach a trigger. The parameter bounds the output as usual, and it also caps the summary's length. Pick a generous figure, such as 16000, so that a long summary has room.

```python
response = client.beta.messages.create(
    betas=["compact-2026-01-12"],
    model="claude-opus-5-6",
    max_tokens=16000,  # also caps the summary
    messages=messages,
    context_management={"edits": [{"type": "compact_20260112"}]},
)
```